**Scripting against Anthropic's tunnel certificate API with a setup token**

*I'm writing automation for our Claude Enterprise MCP tunnel that hits the same API the setup component uses for its CA. Is the setup token all I send?*

A beta header has to go with it. The setup component of the tunnel stack adds its certificate authority (CA) through Anthropic's tunnel certificate API, and that API is in beta. When your own code calls it with a setup token, this header is required:

```
anthropic-beta: mcp-tunnels-2026-06-22
```

The setup token itself comes from an Owner or Primary Owner, who creates it in claude.ai. It works for one tunnel and has a lifetime of 1 or 7 days.